**Client tool definition fields (beta token counting, Claude API)**

A client tool definition is one entry in the `tools` array that you send to the Claude API's beta token counting endpoint, `POST /v1/messages/count_tokens`. It has three parts. The `name` identifies the tool. The `description` explains the tool; it is optional, though strongly recommended. The `input_schema` is a JSON schema (draft 2020-12) that describes the shape of the `input` value the model will write in its `tool_use` output content blocks. These fields describe client tools, which your own code runs. Server tools, such as web search, each have their own behavior.